**Q: I'm new to IP work, and my boss prefers a gentle touch with infringers. We set our posture to conservative in the ip-legal plugin. I assume even then the letter has to include a hard deadline and a threat of suit?**

No, it needs neither. When the enforcement posture in the practice profile is conservative, the `/ip-legal:cease-desist` skill in Anthropic's claude-for-legal repository calls for soft letter framing. The deadline is longer, or there is no hard deadline at all. The letter opens in a "we'd like to discuss" manner, and consequence language is muted or absent. Explicit mention of litigation, statutory damages, fees and injunctive relief is what the skill prescribes for the aggressive posture instead.